After a dropped stream, what should a Claude Managed Agents client do with the calls it finds when catching up? Two questions settle each one. Is there already a result for it? Does the client's own log show that it started the call? A yes to either means the call is not started again, and every other call gets an answer. The calls are read from the session's event history, available at `GET /v1/sessions/{id}/events`. Async tools come with separate rules for reconnecting.